A developer calling Claude through `/v1/messages` who wants up-to-date answers, a cap on searches, domain controls or a user location has one place to express all of it. The Messages API takes a `web_search` tool in the `tools` of the request. Its presence enables searching, and it carries `max_uses`, domain lists and `user_location`.